**If a workflow dies halfway through a phase, do I need to clean up the dangling phase spinner myself?**

You don't. In Claude Managed Agents (beta), every phase (a named stage of a workflow run) that starts also gets a `workflow_run.phase_ended` event, and it arrives before the run's `workflow_run.status_ended`. If a phase is still open when the run ends, the run's end closes it, so your spinner receives its stop signal.

What you shouldn't do is turn that signal into a success mark. The end event looks the same whether the workflow left the phase or the run's end closed it, and it doesn't say whether the phase's work completed. A neutral label such as "ended" is accurate.